The brief template in the deal-team-summary skill, from Anthropic's corporate-legal plugin (anthropics/claude-for-legal), opens with a work-product header followed by a privilege warning. The warning reads: "This brief aggregates privileged diligence findings and inherits the sources' privilege and confidentiality status. Distribution beyond the privilege circle (including to broader business teams) can waive privilege — confirm the distribution list matches the privilege circle before sending." The header itself comes from the plugin's configuration and differs by role.